**Code review question: a teammate's Managed Agents consumer only exits on `end_turn`. Is that enough?**

It misses several exits. A Claude Managed Agents client should stop reading the event stream in two cases: when `session.status_terminated` arrives, or when `session.status_idle` arrives with any `stop_reason.type` other than `requires_action`. Besides `end_turn`, that second case covers `retries_exhausted` and `budget_reached`.

People tend to overlook `budget_reached`. It means the session paused at its spend cap, and only a budget update can resume it. Break on it unless your client intends to change or remove the budget. Ask your teammate to invert the test: stay in the loop for `requires_action`, where the agent is waiting on a client-side event, and leave for every other idle reason.